# The agentic loop in the Claude Agent SDK

An agentic loop is a cycle in which a model requests an action, receives the result and decides what to do next. In the Claude Agent SDK, that cycle exists only when the agent has tools to call.

Consider an agent configured with a model and a system prompt and nothing else. The model replies once and the turn is over. The SDK is still at work in that case, since it manages the connection lifecycle, streaming and message parsing, but there is nothing to loop over. Such an agent also cannot look anything up, however good its prompt is. Stage 0 of the guided demo in Anthropic's agent-sdk-workshop repository shows the result with `claude-sonnet-4-6`: asked to brief you on a fictional company, it writes something articulate and well organized that is probably wrong, vague or hedged with phrases like "as of my training data". A pointed follow-up about the company's Q4 revenue gets no confident answer.

Once tools are configured, the SDK runs the loop:

1. The model sees the available tools in its context.
2. It chooses which to call and with what arguments.
3. The SDK executes the calls.
4. The results return to the model.
5. Steps 2 through 4 repeat until the model has enough to write its answer.

For Python functions decorated with `@tool` and bundled by `create_sdk_mcp_server()`, step 3 happens locally, inside the application's own process, and no subprocess is started. The developer supplies the tools, and the SDK handles the orchestration, so the loop itself is never written by hand.